A build server at a logistics company runs `claude -p` jobs overnight. Reading the morning logs, site reliability engineer Nadia finds a token refresh failure and starts planning to re-authenticate the machine. The full line points elsewhere:

```text
Failed to refresh OAuth token: the disk that holds the Claude Code config directory (~/.claude by default), or your disk quota on it, is full. Delete files you no longer need on that disk and retry; signing in again won't help
```

This is how Claude Code's full-disk login refresh error reads in non-interactive mode (`-p`) and in the Agent SDK. A new login couldn't be saved while the disk is full, so signing in solves nothing. Nadia should delete unneeded files on the disk holding the config directory, `~/.claude` unless `CLAUDE_CONFIG_DIR` is set, and rerun the script's `claude -p` command.